**Do my plugins follow me to a remote machine?**

*New to this. I have some plugins enabled in Claude Desktop and a few skills on my Claude account. When I start an SSH session on my dev box, are they available there?*

Most of them are. An SSH session runs Claude Code on the remote machine, and Claude Desktop copies over most of your enabled user-scope plugins, along with most of the plugins and skills from your Claude account. Some can be left behind, and the session lists the plugins that Desktop omitted.

Check their contents before you connect. Plugin and skill files are copied exactly as they are, so a secret stored in one ends up on the remote machine. Keep secrets out unless you trust that machine with them.